**Does the Claude API work out from the wording of a tool result that a job is unfinished? A teammate says a sentence like "export in progress" is enough.**

It isn't enough. The `status` field decides this, and the text in `content` has no effect on it. When the first `tool_result` for a call has no `status`, it's a final result, even if it says that the work is continuing. The call has then ended and accepts no late results, so the export's outcome can't be attached to it afterward.

To make a custom tool's call async, mark the first result as running:

```json
{
  "type": "tool_result",
  "tool_use_id": "toolu_01",
  "content": "Export started. It is still running.",
  "status": "running"
}
```

That request must also include the wait tool (`wait_20261101`) in `tools`.